A newer version of a plugin can exist in a Claude Enterprise organization without members receiving it. This is the case when the plugin is pinned to an earlier version. The Plugins API shows the state in the plugin object: the pin appears as `served_version_pinned: true`, and the two version IDs differ. The version members actually get is named in `served_version_id`, while the most recent stored version is named in `latest_version_id`.